`compaction_block_misplaced` is a 400 error in Claude API on-demand compaction (beta `compact-2026-09-04`) meaning that summarized messages remain in front of the `compaction` block. Remove them so the block comes first in `messages`. `compaction_nothing_to_summarize`, also a 400, means `messages` has no `user` or `assistant` content, for example an empty list; send at least one such message. A request carrying more than one `compaction` block gets a 400 too, and the fix is to send exactly one, the newest.